The `artifact_type_..._enabled` update types in the Claude Compliance API record changes to the organization settings that let members create Anthropic's built-in Artifact types. They appear in the `updates` array of a `ClaudeOrganizationSettingsUpdated` activity from `GET /v1/compliance/activities`:

- `artifact_type_slides_enabled`: Slides
- `artifact_type_design_enabled`: Design
- `artifact_type_design_systems_enabled`: Design systems
- `artifact_type_docs_enabled`: Claude Docs
- `artifact_type_motion_enabled`: Motion
- `artifact_type_dashboards_enabled`: Dashboards

```json
{
  "type": "artifact_type_motion_enabled",
  "current_value": true,
  "previous_value": false
}
```